Priya leads a mobile app team that uses Claude Code every day in its out-of-the-box form. She keeps a shared note of project conventions that teammates paste in by hand, and she suspects there are better ways to adapt the tool to her team. She doesn't know which options exist or what they are called.

The Claude Academy course Claude Code 101 lays them out in its fourth part, "Customizing Claude Code". That part has five lessons, in this order: "The CLAUDE.md file", "Subagents", "Skills", "MCP" and "Hooks". Priya can work through the five to learn what each option offers and then decide which suit her project. "Hooks" is the last lesson of Claude Code 101 before the course quiz.